While prototyping on a dev machine, or working in an isolated directory, approving every file change slows a Claude Agent SDK agent down. A developer who trusts Claude's edits can have them approved automatically, together with common filesystem commands such as `cp`, `mv`, `touch` and `mkdir`, by choosing the `"acceptEdits"` value for `permissionMode` (TypeScript) or `permission_mode` (Python). Two limits apply. The automatic approval covers the working directories only, and any other Bash command is still handled under the default rules.